**Q: My Android emulator is flaky at startup, which makes testing my Flutter Zoom Video SDK app painful. I assume switching to a real phone is a sensible move?**

It is, and it's what the Zoom plugin recommends. The Flutter setup guide in its Video SDK skill (the plugin is partner-built and sits in Anthropic's knowledge-work-plugins repository) recommends a physical Android device and says to run on a real phone when emulator startup is unstable. You set it up with ADB, the Android Debug Bridge:

```bash
adb pair <ip:pair-port> <pair-code>
adb connect <ip:connect-port>
adb devices -l
```

The pairing address and code come from Wireless debugging. The connect command uses the mDNS connect port. Finally, `adb devices -l` lists the devices.